**Stash and branch messages that point to teleport in Claude Code**

When Claude Code says `Nothing was stashed: refs/stash is set, but git lists no stash entries` or `Nothing was stashed: this checkout has a MERGE_AUTOSTASH record`, it is describing the git stash state of the local checkout. The wording `the stash list holds something /teleport did not put there` covers an unexpected stash entry. These messages, together with `Branch '<branch>' was not checked out`, all fall under the requirements of Claude Code's teleport feature, `/teleport`.